**Line-by-line reading: checking a cap and adding a group member in Python**

This script for a Claude Enterprise organization uses the Python SDK's `client.beta.organization` methods. It reads a member's effective spend limit (the cap that currently applies to them) through the Spend Limits API, then places the member in an RBAC group for an incident. The read needs an Enterprise Admin API key with `read:spend_limits`.

```python
import anthropic

client = anthropic.Anthropic()

effective_limits = client.beta.organization.spend_limits.effective.list(
    user_ids=["user_01AbCdEfGh"], period=["monthly"]          # A
)

for effective_limit in effective_limits:
    scope = effective_limit.scope
    if scope.type == "user":                                  # B
        amount = effective_limit.amount or "unlimited"        # C
        print(f"{scope.user_id}: {effective_limit.period_to_date_spend} of {amount}")  # D

member = client.beta.organization.rbac_groups.members.add(
    "rbac_group_01UvWxYzAbCdEfGhIjKlMn", user_id="user_01AbCdEfGh"  # E
)
print(member.user_id, member.rbac_group_id)
```

**A.** Each filter takes a list. During an incident, run this read ahead of any raise so the original cap can be stored and restored later.

**B.** The type test guards the access to `scope.user_id` that follows.

**C.** A null `amount` signals that no cap applies, so the script prints a word in its place. An `amount` of `"0"` means something else: included usage only.

**D.** `period_to_date_spend` is informational. If the spend reading is temporarily unavailable, the API returns `"0"` and no error, so a busy member can appear to have spent nothing.

**E.** The group ID goes first, without a keyword. The result carries `user_id` and `rbac_group_id`. To end the membership, call `DELETE /v1/organizations/rbac_groups/{rbac_group_id}/members/{user_id}`.